A procurement officer at a wealth manager is reviewing software requests. Developers want one AI tool, office staff want another, and leadership has already chosen an assistant for the whole firm. He asks whether adopting one company-wide assistant has to mean refusing the others.

At Norwegian Bank Investment Management (NBIM), manager of Norway's sovereign wealth fund, it did not. Anthropic's financial services guide to building autonomous AI agents notes that NBIM deployed Claude for Enterprise to all 700 employees and also used complementary tools. Two are named: Cursor for developers and Microsoft Copilot for Office tasks. The guide lists them as part of NBIM's multi-layered AI strategy, next to Claude, its internal data integrations and its staff training. The officer has an example of a large investor running Claude organization-wide with these two tools serving particular kinds of work.